A software consultant has received a client agreement with a clause she does not trust, and she has decided that a lawyer should read the actual document rather than her summary of it.

The LegalZoom connector for Claude includes three tools whose names match that need:

```
request_attorney_review
prepare_document_upload
attach_document_to_attorney_review
```

Going by the names, `request_attorney_review` asks for an attorney's review, `prepare_document_upload` prepares the upload of a document such as her agreement, and `attach_document_to_attorney_review` attaches a document to that review. They are three of the eight tools the connector provides. Its Claude marketplace listing says that when matters require professional expertise, users are routed directly into LegalZoom's network of vetted attorneys, and contract questions are among the matters it names.